**Q: Which contract clauses does the /review-contract skill go deep on?**

The /review-contract skill, part of the legal plugin in Anthropic's knowledge-work-plugins GitHub repository, gives detailed guidance for six clause areas: limitation of liability, indemnification, intellectual property, data protection, term and termination, and governing law and dispute resolution. Each of the six gets two lists. One names the key elements Claude should review in that clause, and the other names common issues to watch for. The skill reviews a contract against an organization's negotiation playbook. It assists with legal workflows but does not provide legal advice, so qualified legal professionals should review its analysis before anyone relies on it.